**Setting a timeout for Safety Case automation**

*Q: I built a job that drops our verdict into the Case bucket and pages on-call if the case hasn't closed within 15 minutes. It pages every single time. Is my write failing?*

Probably not; the timeout is too short. In Enterprise Frontier Safeguards (beta), a Safety Case is Anthropic's request that your team investigate a set of messages, and your response file is the JSON answer that you write to the Case bucket. Anthropic looks at the `review-responses/` prefix on a schedule, so allow a day between writing the file and expecting the case to close. Move your alert to fire a day after the write. In Google Cloud Storage, the prefix sits under a folder: `<organization ID>/review-responses/`.